**Skipping ahead a few versions of Zoom's macOS Video SDK. Anything to look up first?**

Look up the deprecated APIs, meaning the calls that have been marked as on their way out. The macOS Video SDK versioning reference in the partner-built Zoom plugin for Claude (anthropics/knowledge-work-plugins repository) gives this advice in its compatibility notes: "Track deprecated APIs from reference pages before jumping versions." The order matters in that wording, since the tracking comes before the jump, and the reference pages are where it says to find the deprecations. The same notes cover the period after an upgrade separately, advising developers to revalidate framework linkage and app entitlements once the new version of the Zoom Video SDK for macOS is in place.